SEO Skills is a plugin in the Claude plugin marketplace on claude.com. Its listing names Surendran B as the maker and carries the label "Anthropic verified". The plugin is described as a set of 9 skills for AI agents, covering SEO (search engine optimization) and Search Console work.